**Sample citation object for a parser test**

*Writing a parser. My fixture is one `search_result` titled "API Documentation" with three text blocks: authentication, rate limits, error handling. What does a citation of the middle one look like?*

For the Claude Messages API, with that result first in the request and citations enabled, the object is:

```json
{
  "type": "search_result_location",
  "cited_text": "Rate Limits: The API allows 1000 requests per hour per key.",
  "source": "https://docs.company.com/api-guide",
  "title": "API Documentation",
  "search_result_index": 0,
  "start_block_index": 1,
  "end_block_index": 2
}
```

`source` and `title` are the values you supplied. `search_result_index` is 0 because no `search_result` block precedes this one. Rate limits is the second text block, so the 0-based `start_block_index` is 1, and the exclusive `end_block_index` is 2. `cited_text` contains that block alone, without the authentication or error-handling text. Let your parser accept a null `title`, since the field is a string or null.